# Worked example: deleting one chat with the Compliance API

An administrator at a Claude Enterprise organization wants to remove the claude.ai chat `claude_chat_01H5CWunD7RpVJ5bHa8RCkja`. The tool for this is the Compliance API's Delete chat endpoint.

**The key.** The administrator's existing Compliance Access Key holds only `read:compliance_user_data`, which covers retrieval. Deleting needs `delete:compliance_user_data`, a separate grant made when a key is created in claude.ai. The same scope governs Delete file, Delete project document and Delete project. An Admin API key is no substitute, because these endpoints answer it with 403 Forbidden.

**The scope of the delete.** This chat belongs to the unified Claude experience, where a chat can continue in a session in the cloud. Delete chat removes the cloud sessions that were started for the chat. If one of those sessions started further sessions, the further sessions are not deleted.

**The request.** With a delete-scoped key in the environment variable, the administrator sends a `DELETE` to the chat's URL. The operation can't be undone.

```bash
curl --fail-with-body -sS -X DELETE \
  "https://api.anthropic.com/v1/compliance/apps/chats/claude_chat_01H5CWunD7RpVJ5bHa8RCkja" \
  -H "x-api-key: $ANTHROPIC_COMPLIANCE_ACCESS_KEY" \
  -H "anthropic-version: 2026-10-21"
```

**The response.** A successful delete answers with a confirmation envelope of two fields:

```json
{
  "id": "claude_chat_01H5CWunD7RpVJ5bHa8RCkja",
  "type": "claude_chat_deleted"
}
```

`type` is the discriminator that confirms what happened. The administrator verifies that it equals `claude_chat_deleted` and only then marks the chat as deleted.

To delete a file, a project document or a project, the administrator would keep the method and both headers and change only the URL. The `type` values for those endpoints are given in each endpoint's API reference response schema.